A visible, checkable artifact is task output that can be seen and verified. When a task in a Claude-powered app yields one, an eval-driven cost-reduction search has a documented exception to its usual verdict against multi-model topologies (teams of models), and a task-shape preflight is worthwhile. The rationale is that verification carries over from one model to another, whereas capability does not. The candidate team still has to beat the model×effort frontier, the cost and score results that changing model and effort already offers.